No queue holds Claude Managed Agents webhook events for an endpoint that keeps failing. Once the final try goes wrong, the event is discarded silently. Before that point Anthropic gives each endpoint up to three tries at the event, waiting somewhere from 5 to 120 seconds between them. One exception cuts the sequence short: a response that causes the endpoint to be auto-disabled gets no further try. The spacing scheme behind these retries is jittered exponential backoff.